A teacher preparing for a substitute wants to print only the student handouts, without the lesson plan or his note-taking sheet mixed in. The layout rules in `rendering/claude-artifact.md`, from the `k12-lesson-plan-creation` skill in Anthropic's anthropics/k12-teacher-skills repository, are built for that. Each document gets its own page on the Design canvas with a plain name, such as "Lesson plan", "Student materials" or "Observation template". All of a document's artboards, one per printed sheet, stay on its page, so exporting one page's artboards gives exactly that document.

The file also fixes the order of work. Claude writes the canvas's settings first: the full list of artboards in order, the canvas pages, and the page the canvas opens on, which is the first document's. It then writes the artboards, one batch per document, each on its document's canvas page.